Isometric is a plugin listed in the Claude marketplace at claude.com/marketplace/plugins/isometric. The listing carries the tagline "Agentic certification for the industrial economy." An "Add to Claude" link on that page opens in a new tab and is the way to add the plugin to Claude from the listing.